**Matching genes between reference and spatial data**

Gene overlap between the single-cell reference and the spatial dataset is a requirement for deconvolution with DestVI in scvi-tools. To meet it, step 3 of the DestVI workflow in Anthropic's bio-research plugin keeps only genes found in both AnnData objects, and it does so ahead of any model training. The scvi-tools skill finds the shared set with `var_names.intersection`, names it `common_genes`, and uses it to subset each object:

```python
common_genes = adata_sc.var_names.intersection(adata_spatial.var_names)
adata_sc = adata_sc[:, common_genes].copy()
adata_spatial = adata_spatial[:, common_genes].copy()
```